**Q: I came across Readwise in the Claude marketplace. What does it actually connect Claude to?**

A: Readwise is listed as a plugin in the Claude marketplace, at claude.com/marketplace/plugins/readwise, under the tagline "Save, read, search, and learn". Adding it gives Claude access to your full library, which has two parts: your Readwise highlights and your Reader documents. The listing describes that access as covering the full library, so it is not presented as a recent slice or a sample. You add the plugin through the "Add to Claude" button on the listing page, which opens in a new tab.